**Checking a `marketplace.json` before syncing it to an organization**

A marketplace file written for Claude Code may need edits before a Claude Team or Enterprise organization syncs it from GitHub, since organization sync covers fewer ways of locating a plugin. Entries that use `npm`, `archive`, or `command` are unsupported. Entries that use `git-subdir`, `url`, or `github` are supported. The easiest form points at a folder in the marketplace repository with a relative path:

```json
"source": "./plugins/my-plugin"
```

These options are the `source` types in `marketplace.json`.